`brew install anthropics/tap/ant` is the Homebrew command that puts the latest Claude Platform `ant` CLI on macOS. A source install with `go install` is an alternative and requires Go 1.26.11 or later:

```bash
go install github.com/anthropics/anthropic-cli/v2/cmd/ant@latest
export PATH="$PATH:$(go env GOPATH)/bin"
```

The binary lands in `$(go env GOPATH)/bin`. The second line adds that directory to `PATH` and is needed only if the directory isn't there already.